Resy is a restaurant discovery and booking plugin that appears on the Claude marketplace, at claude.com/marketplace/plugins/resy. Its listing page carries the tagline "Find and book restaurants instantly" and offers an "Add to Claude" button, which opens in a new tab. The entry presents Resy as something a person adds to Claude in order to look up restaurants and reserve tables.